`Client::from_env()` creates the client in the Anthropic Rust SDK (beta), and `client.messages().create(params)` sends a request to the Claude API. The parameters come from `MessageCreateParams::builder()`. `Client` lives at the root of `anthropic`, while `MessageCreateParams`, `MessageParam` and `Model` are found in `anthropic::types::messages`.

```rust
use anthropic::{
    Client,
    types::messages::{MessageCreateParams, MessageParam, Model},
};

#[tokio::main]
async fn main() -> anthropic::Result<()> {
    let client = Client::from_env()?;

    let params = MessageCreateParams::builder()
        .model(Model::ClaudeOpus5_6)
        .max_tokens(1024)
        .messages([MessageParam::user("Hello, Claude")])
        .build();
    let message = client.messages().create(params).await?;
    println!("{}", message.text());
    Ok(())
}
```